**Text from a remote job arriving minutes later**

A job on another system finishes, and its log starts with "Job 12", the same label that your application gave Claude when the work began. The familiar label can make the log look like your own words, yet the content still came from a tool. On the Claude Messages API it therefore needs handling as untrusted input, label or no label. That holds for every late result sent through async tools.